# Datasets and data movement in the BigQuery REST API

The bigquery-api skill in Anthropic's claude-tag-plugins repository treats datasets and data movement as separate parts of the BigQuery REST API. Datasets have their own endpoints, while bulk movement of table data is done by jobs. In the paths below, `{p}` denotes a project and `{d}` a dataset.

A dataset is created by `POST /projects/{p}/datasets` from a `datasetReference`, `location`, `description`, `defaultTableExpirationMs` and `labels`. A `GET` on that path lists datasets, with `all` adding hidden ones, `filter` matching `labels.key:value`, and `maxResults` and `pageToken` handling pages. At `/projects/{p}/datasets/{d}`, the HTTP method determines the operation. `GET` returns `location`, `defaultTableExpirationMs`, the `access[]` ACLs and `labels`. `PATCH` updates part of the dataset and needs only the changed fields, whereas `PUT` is a full replace. `DELETE` removes the dataset, and drops its tables too when `deleteContents=true` is passed.

Each job configures exactly one of `query`, `load`, `extract` or `copy` inside `configuration`. A `load` job brings data from GCS, the storage addressed by `gs://` URIs, into a table. It uses `sourceUris`, `destinationTable`, `schema`, `autodetect`, `writeDisposition`, `skipLeadingRows`, `fieldDelimiter` and a `sourceFormat` of `CSV`, `NEWLINE_DELIMITED_JSON`, `PARQUET`, `AVRO` or `ORC`. An `extract` job runs in the opposite direction, from `sourceTable` to `destinationUris`, with `destinationFormat` and `compression` (`GZIP` or `NONE`); a `*` in the URI shards the output. A `copy` job works table to table, taking `sourceTable` or `sourceTables[]`, `destinationTable`, `writeDisposition` and an `operationType` of `COPY`, `SNAPSHOT`, `RESTORE` or `CLONE`.